# How to check a Zoom Video SDK Flutter app up to a successful join

These steps follow the Video SDK Flutter 5-Minute Preflight Runbook in the partner-built Zoom plugin of `anthropics/knowledge-work-plugins`.

**Step 1: Confirm the SDK.** Make sure the app is a Flutter custom session flow on Video SDK. Meeting SDK is not the surface this runbook covers. Verify too that session events, and not meeting semantics, are what drive the UI and state.

**Step 2: Locate the credentials.** The Video SDK app credentials are the SDK Key and Secret, and the runbook requires them to be stored server-side. The session JWT token has to be generated by the backend.

**Step 3: Resolve the session fields.** Three values must be settled before the join: `sessionName`, `userName` and the role type.

**Step 4: Compare the app's sequence with the runbook's lifecycle order.**

1. Initialize the SDK client/context and register event listeners.
2. Generate or fetch the session token from the backend.
3. Join the session and establish media streams.
4. Handle participant, media and control events during the active session.

Listener registration sits in the first stage, ahead of both the token and the join.

**Step 5: Read an immediate failure.** If the join fails immediately, the runbook's fast decision tree names two suspects. One is a token that is invalid or expired, which sends you back to the backend-generated JWT in Step 2. The other is a session field mismatch, which sends you back to the fields in Step 3.